Sofia, a machine learning engineer, has a powerful workstation that should serve only her own Claude Code cloud sessions. Right now it ends up tied to whichever colleague's session arrives first.

That is the usual behavior of the self-hosted runner, the process that executes sessions in a self-hosted environment (public beta on Team and Enterprise plans): it locks on its first session. `--lock-to-account <id>` pre-locks it to a specific account at startup instead. The value is an email address or a `user_...` ID in the environment's organization.

```bash
claude self-hosted-runner \
  --environment-secret-file /etc/runner/secret \
  --lock-to-account sofia@example.com
```

`SELF_HOSTED_RUNNER_LOCK_TO_ACCOUNT` is the variable form, and both are unset by default. A pre-locked runner never picks up Claude Tag channel sessions, because those have no account.